At a recruiting platform, one shared helper function sends every Claude API call and waits for the answer. It serves both the candidate chat window and a job that rewrites thousands of old job ads into a new template, which nobody looks at until the following week.

A cost profile tests latency tolerance with one question: is a user waiting on every response, or can some work batch? The developer sorts the call sites accordingly. A candidate is waiting in the chat, so those calls stay as they are. The job-ad rewrite is a fit for batch processing, a free win that lowers spend without lowering output quality.

Batching adds latency, so when response time matters too, report seconds beside dollars. Grouping the Usage and Cost Analytics API cost report by `service_tier` shows what already batches, though a Claude Enterprise organization cannot split by service tier.